**How to send 120 events to Managed Agents 0.20.0**

A client with 120 events to deliver needs at least three requests on self-hosted Claude Managed Agents 0.20.0, for example 50, 50 and 20. Sending all 120 together returns a `400` error, although release 0.18.0 allowed larger batches. The cause is a per-request cap introduced after 0.18.0, which limits each request to at most 50 events.